Multiagent orchestration, part of Claude Managed Agents (beta), is a substitute for Claude API calls that `limited` sandbox code makes to pass work between agents. Two things must both be true first. The agents can run in the session's organization, which is the organization that runs the session. They can also safely share one sandbox, its files and its vault credentials. Failing either test, choose a different route, for example a custom tool that your application runs or calls issued from your own servers.